# A conversation about skills between two engineers using Claude Managed Agents

*Priya has built on Claude Managed Agents (beta) for a while. Tom is planning a session in which several agents prepare a slide deck from a codebase.*

**Tom:** I keep seeing the word "skill". What is one, concretely?

**Priya:** A reusable resource that lives on the filesystem and carries expertise for a domain: workflows, context, best practices. It turns a general-purpose agent into a specialist, and the agent picks it up automatically when it's relevant to the task.

**Tom:** Do I need to write one for PowerPoint?

**Priya:** Anthropic has pre-built skills for the common document tasks, which are PowerPoint, Excel, Word and PDF. You reference those by name, for example `pptx` or `xlsx`. The other type is a custom skill, one your organization created through the Skills API. You point to it with its `skill_id` and can add a `version` if you want.

**Tom:** Where do those references go?

**Priya:** In the `skills` array on the agent:

```json
"skills": [
  { "type": "anthropic", "skill_id": "pptx" },
  { "type": "custom", "skill_id": "skill_abc123" }
]
```

**Tom:** Our code-review guidance is already in our repo, though.

**Priya:** Then use the second route. Besides being attached through that array, skills can be loaded from a GitHub repository mounted on the session. The repository's root `.claude/skills` directory is scanned at session start.

**Tom:** With several agents, does each get its own allowance?

**Priya:** No, the limit belongs to the session. The maximum is 500 skills per session, counted once across all of its agents.